**Drafting an on-call runbook. What's the entry for "turn died because the gateway token couldn't be obtained" on self-hosted Claude Managed Agents?**

For servers that use the `oauth_exchange` supplier, the entry has three parts.

The symptom is a turn that ends with a `session.error` event of type `model_request_failed_error`. This happens when either the assertion callback that you built or your OAuth token endpoint fails.

The diagnosis is in the server log. Search for a line that contains this text, which gives the reason:

```text
credential supplier failed
```

The impact is limited to that turn. The session stays usable, so on-call engineers don't need to replace it. They can fix the callback or the token endpoint and continue in the same session.